Creating, finding, editing and sharing documents without leaving a Claude conversation is the purpose that one Claude marketplace listing gives for its connection. That listing belongs to Zoom Canvas, and it says these abilities come from connecting Zoom Canvas to Claude. Its address is claude.com/marketplace/plugins/zoom-canvas, and the tagline shown under the name reads "Create, organize, and share files effortlessly."